**I run an MCP server, and the OAuth client registrations on it keep growing since we added it to Claude as a custom connector. Is something broken?**

Check which **OAuth client** option was chosen for the connector. If it's **Automatic registration (DCR)**, also labeled **Register automatically** in some forms of the **Add custom connector** dialog, the growth is expected. With that option, Claude uses Dynamic Client Registration to register OAuth clients with your Model Context Protocol (MCP) server as users connect, and this adds client registrations over time.

DCR works with most servers. The recommended option is **Claude's OAuth client (CIMD)**, where the server reads Claude's client details from a Client ID Metadata Document that Anthropic hosts, but your server must support that method.